A computer science student would like a shortcut for a review prompt he uses on every assignment, but he has no wish to draft a long markdown file by hand. In Claude Code, such shortcuts are custom slash commands, stored as markdown files in `.claude/commands/`, and Anthropic's CLAUDE.md guide (November 25, 2025) says users don't need to write them manually. He can ask Claude in plain language, as in the guide's example:

```text
Create a custom slash command called /performance-optimization that analyzes code for database query issues, algorithm efficiency, memory management, and caching opportunities.
```

According to the guide, Claude writes the markdown file to `.claude/commands/performance-optimization.md`, and the command is available immediately. The file's name matches the command's name, so he can then type `/performance-optimization` in a conversation.